A story of green pipelines hiding the fact that 9% of tests had stopped running for 3 days appears among Anthropic's published files, but it describes no real outage. The write-up, with its action items to track the executed-test count (done, 06-01) and consider alerting on a count drop (open), is sample material marked FICTIONAL in its heading. It sits with the test fixtures of the On-Call Kit, the anthropics/oncall-kit repository on GitHub, in the directory `test-fixtures/corpus/postmortems/` under the file name `PM-INC-2005.md`.